**New to connectors here! A friend said Claude can search a charity database from Benevity. Where do I switch that on for my own account?**

That feature is the Benevity connector, a link between Claude and Benevity's database of verified nonprofits. It is available on paid Claude plans (Pro, Max, Ultra, Team, or Enterprise). As an individual user, you set it up in four steps:

1. Navigate to Settings > Connectors.
2. Select Browse connectors.
3. Find and select Benevity.
4. Follow the instructions to enable it.

You won't need a Benevity account or any Benevity authentication. Organization owners on Team and Enterprise plans have their own route, through Admin settings > Connectors.